To see which bugs and feature requests rank highest in user feedback over a given window, the AppFollow AI Toolkit plugin for Claude produces a feedback report. Besides those rankings, the analysis gives KPIs (key performance indicators) with changes from the previous window, rating, volume and sentiment trends, and callouts for anomalies. The report's scope can be one app, a whole collection, or selected apps from a collection. The command that builds it is `/feedback-analysis`, and the skill is `feedback-analysis`.